**Responding to a request for a missing MCP resource**

A client may ask an MCP server for a resource, which is context data identified by a URI, and nothing exists at that URI. The server can't treat this as a success or reply with an empty `contents` array. Under the 2026-07-28 Model Context Protocol specification, a JSON-RPC error response is mandatory here, and the code it has to carry is `-32602`, known as Invalid Params.